**Q: Microsoft 365 with Claude for Manufacturing. How do I hook it up, and what does it cover?**

Enable the Microsoft 365 connector in Claude's connector settings. That is the documented step in the plugin's `known-systems.md` reference, whose row reads: "Enable the Microsoft 365 connector in Claude's connector settings. Documents, mail and the export folder".

The connection therefore covers three things for the plugin: documents, mail and the export folder. Microsoft 365 is one of four supported connectors, alongside Oracle NetSuite, Infor M3 and Autodesk Fusion. The same reference lists it as an Anthropic connector that is read-only by default, with write access as an admin opt-in and no write path for Teams.